A connection, in Claude Platform Linked billing (beta), is the record that ties a customer's Claude organization to one of your user profiles. Its identifier is the connection ID. You receive that ID from the code exchange, the step that takes place when you link the customer, and the same exchange returns the customer's OAuth tokens. Have both the tokens and the connection ID in hand before you start calling Claude with that customer's own credential.